**Annotated example: reading a rejected message thread request**

A message thread (beta header `message-threads-2026-08-12`) keeps a Messages API conversation on the server for a short time, so later turns upload only new messages. This body came back with status 400 for a request that set the `thread` parameter:

```json
{
  "type": "error",
  "error": {
    "type": "invalid_request_error",
    "message": "thread: a maximum of 4 blocks with cache_control may be provided when `thread` is set. Found 5.",
    "details": {
      "error_code": "thread_unsupported_request",
      "unsupported": ["cache_control"]
    }
  },
  "request_id": "req_011CSHoEeqs5C35K2UUqR7Fy"
}
```

`error.type` follows the status. The 400 thread errors carry `invalid_request_error`, and the 404 error `thread_not_found` carries `not_found_error`.

`error.details.error_code` identifies the problem. Here, `thread_unsupported_request` says that the request relies on a feature or organization setting that threads can't handle. Most unsupported thread requests get this code. The remedy is to take the feature out or to send the whole conversation without `thread`.

`error.details.unsupported` is not always present. When it is, it names the cause:

- `cache_control`: more than 4 breakpoints, as above.
- `context_management`: context management or compaction that threads don't support.
- `fallbacks`: the request sets `fallbacks`, which the organization can't use with threads.
- `hipaa`: HIPAA readiness is enabled for the organization.
- `inference_hooks`: Inference hooks are turned on for the organization.

New values can appear, and a client that meets an unfamiliar one should send the full conversation without `thread`. Only one condition is named even when several apply, so removing the fifth breakpoint may reveal another rejection.

This error arrived before the model ran. No tokens were used, and both the thread and its expiry time stayed as they were.

A parser can't assume that `error_code` exists. A continue request (a later turn on the thread) that lacks `previous_message_id`, or that includes `system` or `tools`, returns a 400 error with no code.